OTPS (output tokens per second) and TTFT (time to first token) are the two measures to keep apart when evaluating fast mode on Claude Platform. Fast mode raises OTPS, the rate at which a response's tokens are generated. It does nothing for TTFT, the delay before the first token shows up. Streaming messages work with fast mode, and a streamed response is where the higher OTPS is easiest to see.